**Our app still routes some customers to `claude-sonnet-4-6` and `claude-haiku-4-5-20251001`. I heard Enterprise Frontier Safeguards only covers the newest generation, so are those left out?**

Both are supported. Offering Enterprise Frontier Safeguards (EFS) to customers, which is in beta, covers several Claude 4 models as well as newer ones. The supported IDs by family are:

- Fable: `claude-fable-5-2`, `claude-fable-5-1`, `claude-fable-5`
- Opus: `claude-opus-5-6`, `claude-opus-5-5`, `claude-opus-5`, `claude-opus-4-8`, `claude-opus-4-7`, `claude-opus-4-6`, `claude-opus-4-5-20251101`
- Sonnet: `claude-sonnet-5-6`, `claude-sonnet-5-5`, `claude-sonnet-5`, `claude-sonnet-4-6`
- Haiku: `claude-haiku-5-5`, `claude-haiku-4-5-20251001`

That makes sixteen models. Two of the IDs carry a date suffix, `claude-opus-4-5-20251101` and `claude-haiku-4-5-20251001`, so compare your routing configuration against the exact strings.